**The cells a Claude cost search never visits**

Any search over Claude models and effort levels leaves part of the grid untested. Each cell of the grid pairs a model tier with an effort level, and an eval decides whether the cell clears a quality floor. The untested regions follow from the search rule, so they can be predicted and covered on purpose.

*The gap above a bottom-up sweep.* A sweep that begins low moves up a tier only when quality fails. If a lower tier passes but is expensive, nothing triggers that move. The next tier up at low effort may be both cheaper and better, and it is never run. This gap matters because tier order does not reliably give cost order: a higher-tier model can cost less per run than the one below it.

Bottom entry is defensible in two situations. One is steady-state trimming, where the app already runs a current-generation model with a tuned prompt. There, effort is swept downward from the present setting, and one probe of the next tier up at low effort is always added to close the gap. The other is a total budget of a cell or two together with a round-0 diagnostic reading of "exception class".

*The gap at the expensive corner.* A cost walk by construction never fires the priciest cell, so a migration that passes early does not learn what the top tier at high effort would have delivered. The remedy is one declared quality-reference cell, either that top-right cell or the above-grid frontier tier at low effort. It runs outside the cost walk and is marked as such in the plan. A tight budget can omit it.